A developer who builds cost reports for two clients sees workspace IDs in one client's output and only nulls in the other's, although the query is identical.

The organization type explains it. In the Claude API's Get Cost By Dimension endpoint (`GET /v1/organizations/analytics/cost`, in beta, header `anthropic-beta: analytics-usage-cost-2026-08-24`), `group.workspace_id` is the tagged ID of the workspace where usage occurred. A Claude Platform organization's default workspace has its ID reported. For a Claude Enterprise organization, the field is null for the default workspace, which is its only workspace.

If she also wants spend per user profile, `group.user_profile_id` gives the profile as a tagged `uprof_` ID and is null for usage that named no profile. Each field is populated only when she asks for it, with `group_by[]=workspace_id` or `group_by[]=user_profile_id`.